**How to close an NCR in the Quality Register**

In the Claude for Manufacturing plugin, the user decides when a nonconformance (NCR) is closed in the Quality Register, the live dashboard built from the `ncrs` collection. That collection holds one row per NCR, written by the NCR or 8D run concerned, and it is what lets a run that knows only its own NCR produce a page listing all of them. The page has no in-page editing, so for now a close goes through the conversation.

1. **Tell the skill.** Name the NCR in the request, for example "close NCR-2026-0141".
2. **Let it update the row.** The skill sets the row's status to `closed`, records who said so and when, and republishes the page.
3. **Read the report.** Any line that gives the register's URL is followed by this warning:

   > *Internal: it lists customer names and notification deadlines. Check who you share it with.*

4. **Have the owner close the NCR itself.** A close in the register does not close the NCR in the plant's quality system. The skill's instructions are to say that the NCR itself is closed by whoever owns it.

**If the register is unavailable.** The plugin's live-dashboard rules cover a close request that arrives on a run where the register cannot be reached. The skill must say that the close was "not recorded" and that the register was not updated. It must never report the NCR as closed in that situation.